**Q: Where do web searches actually execute when my Claude Managed Agents session uses a self-hosted environment? I assumed everything in the toolset ran on my own worker.**

Not everything does. In Claude Managed Agents, the prebuilt toolset `agent_toolset_20260401` includes file and bash tools as well as two web tools, `web_search` and `web_fetch`. With a `self_hosted` environment, your worker supplies and runs the file and bash tools. The web tools are different: `web_search` and `web_fetch` run on Anthropic's servers regardless of the environment type. That holds for a `cloud` environment and for a `self_hosted` one alike, so your worker is never the machine that performs the search or fetches the URL.